A developer at a weather analytics company wants Claude Fable 5.1 to look closely at parts of busy forecast charts, where fine contour labels get missed. He has decided to let the model request enlarged sections of an image and is about to design that tool from a blank file.

He can start from an existing one. The crop tool recipe in the Claude cookbook, at https://platform.claude.com/cookbook/multimodal-crop-tool, has a working definition of an image-cropping tool. Such a tool returns a chosen region of an image, cropped and enlarged, which lets the model study specific details in more depth. Claude Fable 5.1 does its best work on dense charts when it can iteratively analyze, crop, and visually verify. A cropping tool helps even alone, when running a container with image-processing libraries such as PIL and OpenCV is too much overhead.